Side-by-side comparison is the reason for rendering four divergent visual design directions as static HTML mockups. All four directions are designs for the same spec, the bill-splitting app spec written in phase 1. This step is phase 2 of the How We Claude Code workshop from Anthropic, and it lives in the `phase-2-planning/` folder.